The `ant` CLI worker for self-hosted Claude Managed Agents (beta) runs with the default memory store settings every time: a 15-second sync interval and deletions set to `"enabled"`. Different values call for `EnvironmentWorker` from the Python, TypeScript or Go SDK, where the sync interval and the deletion behavior are options. Set them at whatever place your code constructs the worker, and that includes a webhook handler.